**Passing data from one Zoom API step to the next**

Later calls in a chain often need the output of earlier ones. In the Zoom plugin for Claude's authorization-patterns reference, each permitted step is executed with the results gathered so far, and its own output is appended under its name:

```javascript
const result = await op.execute(accessToken, results);
results.push({ name: op.name, success: true, data: result });
```

For this to work, every step is written as an object carrying `name`, a `required` flag (true or false), a `requiredScopes` array and an async `execute(token, previousResults)` function. The function that runs these objects is `executeWithDegradation`, an example meant for a developer's own backend.